Two engineers at a translation agency disagree about their subtitle-checking agent. One wants to detect declined work by looking at the stop reason. The other prefers the details object, since it sounds more specific. Each thinks a single field keeps the handler simple.

On Managed Agents (refusals are always on there, in beta on the Claude API and Claude Platform on AWS), both shortcuts have a hole. A refused turn ends with a `session.status_idle` event. On that event, `stop_reason.type` can be `"end_turn"` even though the turn was refused, which defeats the first engineer's test. And `stop_details` can be `null` on a refused turn, which defeats the second.

The handler should read both fields and treat the turn as refused when either `stop_reason.type` or `stop_details.type` equals `"refusal"`. It also has to tolerate a `null` `stop_details` without crashing.